Months after a feature shipped without trouble, a senior counsel realizes that her team treated the issue as more serious than it proved to be. She wonders whether the review tool will learn from that outcome automatically and grade similar findings more lightly next time.

The launch-review skill in the product-legal plugin of Anthropic's claude-for-legal repository does not retroactively calibrate. It grades findings against a risk calibration table, which records what blocks a launch versus what is only FYI at that company. If a launch turns out fine, or badly, in a way that should change the table, a human updates the configuration file:

```
~/.claude/plugins/config/claude-for-legal/product-legal/CLAUDE.md
```

The table lives under `## Risk calibration` in that file. The default memo format has a "Notes for next time" part for patterns that should update the table, but making the edit is the counsel's job.